**Finding which specific error a Claude API file deletion hit**

Code that needs to distinguish `organization_on_hold` from `cmek_key_disabled` after a failed file deletion in the Claude API has to look into the response body, because both arrive with HTTP status 400. For the Delete File endpoint (`DELETE /v1/files/{file_id}`, beta API reference), the path to follow runs from `error` to `details` and then to `error_code`. Written in full, the field is `error.details.error_code`.